**Image dimension limits in the Claude API**

The Claude API's image dimension limits depend on how many images are sent. When a request contains one image, its height and its width can each be at most 8000px. When a request contains multiple images, the maximum height and width drops to 2000px. The limits are stated in pixels and are separate from the 10MB size limit on each image.